**I remember Claude's break and quiet hours options being under "Time and focus," but I can't find that. Where are they?**

Look under Settings > Wellbeing. Settings > Time and focus is where these controls live in Claude's older Settings layout, so which name you see depends on your layout. That one page is where you create, edit, and remove both break reminders, which nudge you after a set amount of daily time with Claude, and quiet hours, which add light friction during windows you have set aside. Use Claude on the web or Claude Desktop to set them. Both features are in beta on Free, Pro, Max, and Ultra plans.